**Last step of a cleanup on Claude Platform: workspaces archived, user profile still to delete. Which workspace do I send it through, and will the old ID vanish from the archived ones?**

Send `DELETE /v1/user_profiles/{id}` through a workspace that isn't archived, since archiving stops all requests through a workspace. Should the API respond with a `400`, read the message and follow it. It can give a time to wait before you retry.

The old ID won't vanish. After the delete, each archived workspace still shows the deleted `uprof_` ID in its `user_profile_id` field, and you can't clear that field. Seeing the ID there doesn't mean the delete failed: the user profile endpoints return a `404` for a deleted ID.